CMEK stands for customer-managed encryption keys, a Claude feature in which the encryption key stays with the customer. The key itself lives in the customer's own key management service (KMS). Claude keeps a record that points to that key. The key and the record are two separate things, so deleting the key in the KMS is one action and deleting the record in Claude is a different action.